A city library wants a progress panel while its cataloging agent works through a donated collection of several hundred books, with many helpers running in stages. The agent is built on Claude Managed Agents, and the developer needs the setup steps.

The feature is dynamic workflows, released in beta on October 9, 2026. The agent writes a workflow, a program that runs many agents in phases and combines their results, and the server executes it in the background as a workflow run.

1. Send the `managed-agents-2026-04-01` beta header.
2. Set the agent's `multiagent` field:

```json
{"type": "multiagent_20261001", "workflows": {"type": "enabled"}}
```

3. Say in the system prompt when to start a run, such as "Start a workflow run for any donation over fifty titles."
4. Feed the panel from `workflow_run.*` events on the session's event stream.